`delete:compliance_user_data` is the scope that a Compliance Access Key needs in order to delete a Claude Tag session through the Compliance API. A primary owner or organization owner selects it when creating the key. The scope also covers deleting chats, files, projects, and code artifacts, so any key that already carries it can delete Claude Tag sessions as well. Session deletion is in beta and requires the Enterprise plan with the Compliance API enabled.